Visitors to a science museum ask a talking kiosk questions, and a Go service sends Claude Opus 5.6's answer to a speaker. The exhibit team wants the model's reasoning on a staff console and only the answer spoken aloud.

The Claude API returns the two as separate content blocks. One or more `ThinkingBlock` items, which hold the reasoning, come before the `TextBlock` with the answer. In the Anthropic Go SDK, loop over `resp.Content` and use a type switch on `block.AsAny()`:

```go
for _, block := range resp.Content {
    switch b := block.AsAny().(type) {
    case anthropic.ThinkingBlock:
        showOnStaffConsole(b.Thinking)
    case anthropic.TextBlock:
        speak(b.Text)
    }
}
```

Each case reads a different field: `b.Thinking` for reasoning and `b.Text` for the reply. The two helper functions belong to the kiosk's own code. On Opus 4.7 and later, `b.Thinking` is empty unless the request sets `Display: anthropic.ThinkingConfigAdaptiveDisplaySummarized` on `anthropic.ThinkingConfigAdaptiveParam`.